**What are the "gatekeeper agents" Cyera uses, and why did it need them?**

They are agents that check a ticket for errors before the ticket is allowed into Asana. Joe Tustin, Principal Technologist for Applied AI at Cyera, said he was pushing very hard for tickets to have no errors at submission. The problem he noticed was specific to the design team: people were not attaching their Figma files. In his example, a ticket that should have been quite easy went back and forth four times because a URL had not been added.